A thesis advisor agrees to let her student work through a structured planning process but asks what she will have to read when it is over.

In the complete workflow (Skill 9) of the scientific-problem-selection skill in Anthropic's Bio-Research plugin, each skill leaves a document behind, in this order:

1. Skill 1: Problem Ideation Document
2. Skill 2: Risk Assessment Matrix
3. Skill 3: Impact Assessment Document
4. Skill 4: Parameter Strategy Document
5. Skill 5: Decision Tree Map
6. Skill 6: Adversity Playbook
7. Skill 7: Problem Inversion Analysis, produced only if needed
8. Skill 8: Integrated Project Plan plus Communication Materials

The student may begin with nothing more than a vague idea or area of interest. The stated end point is a comprehensive, rigorous project ready to execute.